**I'm a grad student and new to all this. What is Claude Science, and do I need a particular device for it?**

Claude Science, in its current form, is part of Claude. It adds tools for scientific research to your chats, and those chats can be in Claude on web, desktop, or mobile, so you aren't tied to one kind of device. You or your organization add it to Claude, and then you use it from a chat. An older product with the same name, the Claude Science desktop app, was a separate app for a computer or a Linux server, and it has closed. The page at claude.ai/science shows whether Claude Science is on for you.